**Q: My understanding is that any edit to a skill managed by `anthropic_skill`, including renaming it in `SKILL.md`, just publishes another version. Correct?**

Not for a rename. In the Anthropic Terraform provider, the `anthropic_skill` resource manages a Claude skill, a directory of files with `SKILL.md` at its root, and it treats the two kinds of change differently. Changing a file publishes a new version of the skill. Changing the `name` in `SKILL.md`, together with its directory, replaces the skill instead.

The difference matters because replacing a skill deletes every published version. Terraform also refuses the replacement while `deletion_protection` is `true`, which is its default, so a rename needs that argument set to `false` and applied first.